Choosing a message queue has left architect Fatima with thirty browser tabs and a spreadsheet of claims she can't verify. She wants one answer that shows where each statement came from.

Claude Code bundles a built-in workflow for this, `/deep-research <question>`. A workflow is a script that orchestrates many subagents in the background. This one fans out web searches on her question across several angles, fetches and cross-checks the sources it finds, and votes on each claim. At the end it returns one cited report, with the claims that didn't survive cross-checking filtered out.

The command requires the WebSearch tool to be available. Dynamic workflows themselves are available on all paid plans, with Anthropic API access, and on Amazon Bedrock, Google Cloud's Agent Platform and Microsoft Foundry. On Pro, Fatima would turn them on in `/config`.